A vice president told a group to reinvent its work with AI. Soon the group had drifted back to its old routine, since every usual step still applied. She wants to know what to change before trying again.

DoorDash co-founder Andy Fang had seen this pattern, as he recounted in an "Office Hours with Boris Cherny" conversation. In the beginning, he observed that people asked to do this within the confines of their normal job, still going through all the same processes, give up pretty quickly.

What worked really well to make people feel safer, Fang said, was empowering them in two ways. Teams get a token budget for reimagining things with AI. They are also asked to raise to the cross-functional leadership team whatever is hindering them outside of just generating code.